A team with a TypeScript service, a Python script and a Ruby app has only one spelling to remember for Claude Managed Agents (beta). In each of those three Anthropic SDKs, the path starts at the client, goes through `beta`, and ends in the resource name. Sessions use the first line below and agents use the second:

```
client.beta.sessions
client.beta.agents
```

Other Anthropic SDKs differ: Go, for example, writes `client.Beta.Agents`.